**Q: An MCP server I use in Claude Code keeps loading some tools upfront even though tool search is on. I never set `alwaysLoad`. Can I force them to be deferred?**

Yes, on Claude Code v2.1.287 or later. A server's author can mark individual tools to load upfront by putting `"anthropic/alwaysLoad": true` in a tool's `_meta` object. When your configuration leaves `alwaysLoad` out, those marked tools load upfront. To override the author, set `"alwaysLoad": false` in that server's entry in your MCP configuration:

```json
{
  "mcpServers": {
    "core-tools": {
      "type": "http",
      "url": "https://mcp.example.com/mcp",
      "alwaysLoad": false
    }
  }
}
```

All of the server's tools then stay behind tool search, including the ones the author marked.